**What's the top thing holding small businesses back from AI, per Anthropic's research?**

Data security. It was the most-cited barrier to AI adoption in a survey of 503 small business decision-makers that Anthropic ran before launching Claude for Small Business, its Claude Cowork plugin. Questions about data privacy, security and governance were also the first asked at every stop of the Claude SMB Tour workshops, such as what exactly Claude can see once QuickBooks is connected. Lina Ochman, Anthropic's Head of U.S. SMB, wrote on September 10, 2026 that the confusion has a cost: in Anthropic's product data, owners confident enough to connect their tools get far more value, and adoption stalls when there is doubt.